**Troubleshooting the IP allowlist Admin API**

These entries cover the beta `/v1/organizations/ip_allowlist` endpoints, which read (`GET`) and replace (`POST`) an organization's list of permitted address ranges.

**Direct HTTP calls don't work, but SDK calls do.** Compare headers. Every request needs `anthropic-version` and `anthropic-beta: admin-ip-allowlist-2026-10-22`. The SDK and the `ant` CLI supply the beta header on their own, which makes it easy to forget in hand-written requests.

**Reads work in a Claude Console organization, but replacing the list doesn't.** A Console Admin API key or a suitable personal or service account key can read the list, while replacing it calls for an access token. If you already exported `ANTHROPIC_AUTH_TOKEN`, check for a leftover `ANTHROPIC_API_KEY`. With both present, the SDK and `ant` send the key. Remove it:

```bash
unset ANTHROPIC_API_KEY
```

**The management script itself is blocked.** While the allowlist is on, these requests must come from a listed address. A host with both address families may be connecting over IPv6 when only its IPv4 range is listed, and each family needs its own range.

**An update returns 409.** The `ip_ranges_version` you sent, the string that identifies the list you read, is no longer current, and your request would have changed the list. Nothing was saved. Fetch the list again, reapply your edit to it, and submit that result with the version from the new read.

**The update succeeded, but traffic behaves as before.** Changes can need as long as 15 minutes to take effect, removals included, and certain Claude Enterprise connections take more time. If applications see 403 responses, look for an address you missed and add it.